Keeping stakeholders informed means writing updates that suit both the readers and how often they hear from the team. In Claude Cowork, a product manager who needs an update fitted to a particular audience and cadence can have Claude generate it with a skill from the Product Management plugin. The skill to use is `/stakeholder-update`.